Before approving a new tool for her data platform team, Anjali wants to know what happens between typing the command and seeing results. She has to explain the sequence at a team meeting.

The `/code-review` command in Anthropic's Code Review Plugin works through seven steps in order:

1. It checks whether a review is needed at all.
2. It gathers the relevant CLAUDE.md files, which hold the repository's guidelines.
3. It summarizes the changes in the pull request.
4. It launches 4 agents in parallel, each reviewing independently.
5. It scores every issue from 0 to 100 for confidence.
6. It filters out issues that score below 80.
7. It outputs the review, to the terminal by default or as a pull request comment with the `--comment` flag.

Anjali can point out that scoring and filtering both happen before any output appears.